If the Claude Cookbook's Python Slack bot for Claude Managed Agents stops during setup with a `RuntimeError` such as "ANALYST_ENV_ID not set. Run data_analyst_agent.ipynb first.", one of its three required variables is missing. The same check covers `ANALYST_AGENT_ID` and `ANALYST_AGENT_VERSION`, and a gap in any one of them triggers the error. All three are written to `.env` by the prerequisite notebook, so the fix is to run `data_analyst_agent.ipynb` before starting the bot.